The National Foundation for Education Research is the body that Anthropic's Dolly case study cited on the UK teaching workload. According to that citation, workload pressures had pushed teacher supply in the UK to a critical state. The case study used the finding as background for Dolly, a company whose platform uses Claude in Amazon Bedrock to save UK teachers time.